**The code behind my custom tool is plain synchronous Python and takes a while. Is it OK to call it directly inside a `@beta_async_tool` function for Claude Managed Agents?**

No. With the session tool runner, the SDK helper that executes allowed custom tool calls beside your own event loop, async tools must not block. Move the blocking work into `asyncio.to_thread`:

```python
import asyncio

from anthropic import beta_async_tool

@beta_async_tool
async def run_tests(test_path: str) -> str:
    return await asyncio.to_thread(run_suite, test_path)
```

Here `run_suite` stands for your own synchronous function. The same rule covers your approval function, the code you write to decide whether a paused tool call gets `"allow"` or `"deny"`. If that function does something blocking, such as waiting for a person's answer, run it through `asyncio.to_thread` too.